In the data handling terms for Claude Managed Agents, the HIPAA status reads "Not eligible". Managed Agents is in beta on the Claude API and Claude Platform on AWS, and this status applies to all of its sub-features. Prebuilt self-hosted workers, the `ant` CLI and SDK processes that claim sessions from a queue and run their tool calls on your own hosts, are one such sub-feature. They are therefore not HIPAA eligible.